Claude Code marked a step change at the trading firm Optiver in late 2025. By then Optiver's engineers had been using AI coding tools for 2 years. Pat Cooney, the firm's Head of Platform Engineering, described the shift this way: "Claude Code was an adoption moment that we hadn't seen before, even with the existing coding agents that we had."